Consider a Claude agent that is asked to write a file, and a grader that passes the case because a pre-seeded file was already present. The verdict describes the environment and says nothing about the agent. Host repo state and the wall clock can distort a verdict in the same way. Ahead of round 1 in `/claude-api hillclimb`, the loop for improving an app against a fixed eval, confirm for each grader behind a gate that it inspects the agent's real output artifact and that nothing external sways it. One failing the second test has escaped its fixture.